**Q: I figured Apple Health access for Claude was all or nothing, like a single toggle. Can I share my workouts but keep my weight out of it?**

You can. Health permissions in Claude for iOS work differently from other app permissions. When Claude requests health access, you see the standard iOS Health permissions screen, where you choose exactly which data types to share. That lets you allow workouts and leave weight unshared. To modify your choices at any time afterward, go to **Settings > Health > Data Access & Devices > Claude**. Health features are in beta, require a Pro, Max, or Ultra plan, and are currently limited to users in the US.